Writing a chat front end for a travel agency, Noor added a "stop everything" button. Her shortcut loops over every request ID from the whole session, including bookings that finished an hour ago, and sends a stop message for each to the Model Context Protocol (MCP) server over stdio.

That loop breaks a requirement of MCP version 2026-07-28. A cancellation notification (`notifications/cancelled`) from a client MUST only reference a request that meets two conditions: the client previously issued it, and it is believed to still be in progress.

Noor changes her client to keep a list of its own outstanding requests, removing each ID when a response arrives, and the button cancels only what remains. The condition concerns what the client believes; network latency can still mean the server has already finished when the notification arrives.